**Q: The Claude for Government Analytics API shows one member with an amount of "288.678000" in USD for 73 requests. Did she really spend $288 in a week?**

No. `amount` is in US cents, so `"288.678000"` is about $2.89. A row from the `/cost` path of the Analytics API (beta) has a `cost` object in place of the `usage` object that `/usage` rows carry:

```json
"cost": {
  "currency": "USD",
  "amount": "288.678000",
  "list_amount": "288.678000",
  "requests": 73
}
```

The `currency` field says `USD`, but you still divide `amount` by 100 to get dollars. The value is a string, so convert it to a number first. `list_amount` equals `amount`, and the figure is an estimate, not your invoice.